A portfolio analyst has a draft plan in hand and wants to see today's holdings beside the suggested ones. In the portfolio-rebalance-review skill of Anthropic's Claude for Financial Advisors plugin, two different things do this, and only one saves anything.

The allocation Before / After comparison follows the draft rebalance plan in the file and is written without any save.

The current-against-proposed comparison is a direction the advisor asks for and is not part of the standard pass. It saves the proposed book as a portfolio of its own on the analytics platform, so the skill has Claude say so in the offer: "compare today's book against the proposed one in [platform], which saves the proposed book to your library there as "[name]" (I can't delete it afterwards)". Accepting that offer is the advisor's agreement to the save.